Keiko, a developer at a logistics company, is building a small dashboard of changes to her employer's Claude organization settings. She searches every update for the word "memory" and finds nothing, although an administrator insists he toggled that setting on Tuesday.

Her search term is the problem. In the Compliance API activity feed (`GET /v1/compliance/activities`), a change to the organization's memory setting is recorded under the type `enabled_saffron`, inside the `updates` array of a `claude_organization_settings_updated` activity. Its `current_value` and `previous_value` are booleans or null. In Python, with `activity` as one parsed item from the response's `data`:

```python
for update in activity["updates"]:
    if update.get("type") == "enabled_saffron":
        print("Memory:", update.get("previous_value"), "->", update.get("current_value"))
```

She can label `enabled_saffron` as "Memory" in her dashboard so colleagues recognize it.